**Preventing a restarted Claude Code agent from continuing a stale turn**

Scripts that restart long-running Claude Code agents with `CLAUDE_CODE_RESUME_INTERRUPTED_TURN=1`, which continues a turn cut off mid-way, risk resuming an outdated prompt. An age cutoff on the last transcript message avoids that. It is given in milliseconds through `CLAUDE_CODE_RESUME_INTERRUPTED_TURN_MAX_AGE_MS`, available since v2.1.211. The special cases are these:

- With no value or `0`, turns that ended in an API error are limited to six hours, and most others have no cutoff.
- With a negative number or something non-numeric, the cutoff becomes one hour.